**Q: What goes inside `scope` on an Anthropic spend limit resource? I can't tell which fields each option takes.**

`scope` on the `anthropic_beta_spend_limit` Terraform resource has three optional nested entries. `user` takes `user_id`, the tagged ID of the member the limit applies to. `workspace` takes `workspace_id`, the tagged ID of the workspace the limit applies to. `organization` has no attributes listed in its schema. A user scope is written like this, with a sample ID:

```terraform
scope = { user = { user_id = "user_01WxYzAbCdEfGhJkMnPqRsTu" } }
```

Which entry you may use depends on your organization: Claude Enterprise sets `user` limits, while Claude Console sets `organization` and `workspace` limits, and setting those two through the API is in an early access preview.